A mobile app developer is writing the code that reads the server's reply after sending two strings to be converted into vectors. He needs to know where the numbers sit and where to see how many tokens were used.

The Claude Cookbooks embeddings guide shows the response from Voyage AI's HTTP embeddings API, a JSON object containing the embeddings and the token usage:

```
{
  "object": "list",
  "data": [
    {
      "embedding": [0.02012746, 0.01957859, ...],
      "index": 0
    },
    {
      "embedding": [0.01429677, 0.03077182, ...],
      "index": 1
    }
  ],
  "model": "voyage-2",
  "usage": {
    "total_tokens": 10
  }
}
```

The top-level `object` field is `"list"`. Each item in the `data` array holds an `embedding` and an `index`. The `model` field names the model, here `voyage-2`, and `usage` reports `total_tokens`, which is 10 in this example. His parser reads vectors from `data` and the token count from `usage`.